A community theatre's volunteer publicist is going away for six weeks and wants the theatre's Facebook announcements lined up before she leaves. How far ahead can she go?

Windsor.ai for Social Media, a Claude marketplace connector, schedules Facebook Pages posts up to 29 days ahead, so the last stretch of her trip lies beyond what she can queue on departure day. Within that limit, the connector can also list scheduled posts or cancel them if a date moves. Its other Facebook Pages changes are publishing text, link, photo, video and Reel posts, uploading images, editing or deleting posts, and replying to Messenger messages. She connects the theatre's Page, asks Claude to schedule the announcements that fall inside 29 days, and confirms each change when Claude asks, as the connector's listing describes.